**Q: My iOS app only joins Zoom meetings and never hosts them. I assumed the meeting number variable was a host thing, so can I skip it?**

No, a joining app needs it too. The Zoom plugin's iOS Meeting SDK reference, part of the partner-built plugin in Anthropic's anthropics/knowledge-work-plugins repository, marks `ZOOM_MEETING_NUMBER` as required for "Join/start". It is the meeting identifier, so the app needs it whether the user is joining a meeting or starting one.

The reference names three places to get the value: the Zoom invite, the Zoom web portal, or the Meetings API. The variable tied specifically to hosting is a different one, `ZOOM_ZAK`, the host authorization token used for a host start.